A project manager at a small drug company wants to look over the list of rival drugs before any time goes into researching them, and she needs to know where the list is saved.

The asset-comps skill in Anthropic's anthropics/life-sciences repository builds that pause into the end of Phase 1, Enumeration. The skill tells Claude to create the `<workdir>/waypoints` directory and write `waypoints/enumeration.json` with all competitors, following the schema in `waypoint-schemas.md`. Claude then checkpoints with the user before proceeding to Phase 2.

Only once the user continues is `waypoints/progress.json` updated with:

```
current_phase="research"
```

The manager can open `waypoints/enumeration.json` at the checkpoint and read the competitors. The phase value is not set to `research` until she continues.